**Source tree of the Anthropic Sandbox Runtime (srt)**

The Anthropic Sandbox Runtime (`srt`) keeps its code under `src/`. Library exports are in `index.ts`, and `cli.ts` is the entrypoint of the `srt` command. The `utils/` folder holds shared utilities for debug logging, reading settings, detecting the platform and executing commands. The `sandbox/` folder holds the implementation: the main manager, Zod validation schemas, violation tracking, two network-filtering proxies and one file per operating system.

```
src/
├── index.ts
├── cli.ts
├── utils/
│   ├── debug.ts
│   ├── settings.ts
│   ├── platform.ts
│   └── exec.ts
└── sandbox/
    ├── sandbox-manager.ts
    ├── sandbox-schemas.ts
    ├── sandbox-violation-store.ts
    ├── sandbox-utils.ts
    ├── http-proxy.ts
    ├── socks-proxy.ts
    ├── linux-sandbox-utils.ts
    ├── macos-sandbox-utils.ts
    └── windows-sandbox-utils.ts
```